Clicks that land before a menu has opened, a conversation swollen with old screen captures, and no record of what happened overnight: these three symptoms hit a school-district tool that updates cafeteria menus on a vendor site. Its developer wrote the executor herself. An executor is the code that carries out Claude's calls from the browser use tool (`browser_toolset_20260801`) against her own browser automation.

She does not need to invent remedies. Guidance written for the computer use tool, Claude's desktop-control tool, applies to browser executors as well. It covers three areas: optimizing model performance with prompting, managing screenshot history, and following implementation best practices, which are action delays, action validation and logging. Action delays address the early clicks, screenshot history management addresses the accumulated images, and logging gives her the overnight record.